An IT trainer has five minutes to explain to a sales department why Claude has two ways of being extended, one for know-how and one for reaching other software. She wants a clean contrast that people will remember.

Anthropic's article "Extending Claude's capabilities with skills and MCP servers" (December 19, 2025) supplies one in a comparison table. A skill is procedural knowledge. It teaches Claude how to do something, and it is best for workflows, standards and methodology. Model Context Protocol (MCP) is tool connectivity. It gives Claude access to something, and it is best for data access, API calls and external actions.

She can illustrate with an example from the same article. A Salesforce MCP server provides the connection and might specify query syntax and API formats. A skill would specify which records to check first and how to structure the output for the team's pipeline review.